SpendSummary is a computed per-member report row in the Claude Enterprise Admin API (public beta, Enterprise plans with usage credits enabled). It is not an addressable resource and has no `id`. Its `scope` has type `"user"` and names the member. `amount` is the effective limit in minor units, where `null` means unlimited and `"0"` means usage credits are disabled. `period_to_date_spend` gives the usage credits accrued since the current period began, also in minor units.

```json
{
  "scope": { "type": "user", "user_id": "user_01AbCdEfGh" },
  "amount": "50000",
  "currency": "USD",
  "period": "monthly",
  "source": { "type": "seat_tier", "seat_tier": "enterprise_standard" },
  "spend_limit_id": "spl_01XyZaBcDeFgHiJkLmNoPq",
  "period_to_date_spend": "31402.5"
}
```